**Which Anthropic client option sets the export URL for traces? I can't find one in the Python SDK.**

There isn't one. The Claude SDK has no exporter settings; its spans (beta) go to whichever OpenTelemetry provider you registered. Exporting is ordinary OTel configuration, such as `BatchSpanProcessor(OTLPSpanExporter())`, plus environment variables set before the process starts:

```bash
export OTEL_EXPORTER_OTLP_ENDPOINT="http://localhost:4318"
export OTEL_EXPORTER_OTLP_HEADERS="authorization=Bearer <token>"
export OTEL_SERVICE_NAME="ticket-service"
```

The endpoint is a base URL, and the exporter appends `/v1/traces` itself. `http://localhost:4318` is the default OTLP/HTTP port of a local OpenTelemetry Collector. Headers are comma-separated key=value pairs, needed only if your backend requires auth. The service name is optional and overrides the Resource defined in code.